A consultant is advising two clients, a small publisher and a large manufacturer, who both want AI to carry out work on its own. She would like to hand them one identical blueprint and wonders whether a good reference guide allows that.

Anthropic's guide "Building effective AI agents" does not promise a single design for everyone. It says that its frameworks and patterns provide a solid foundation, but that an organization's specific implementation will depend on three things: its risk tolerance, its resource constraints, and how ready it is for autonomous systems. The consultant can therefore use the same patterns as a starting point for both clients, but she needs to ask each one how much risk it accepts, what limits its resources, and how prepared it is for agents that act autonomously. Different answers can lead the two clients to different implementations.